The `skills/` directory is where a Claude Code plugin keeps its skills, according to the skill-development skill in Anthropic's plugin-dev plugin. It sits beside `.claude-plugin/` (which holds `plugin.json`), `commands/` and `agents/`. Each skill gets a subdirectory of its own containing `SKILL.md` along with `references/`, `examples/` and `scripts/`:

```
my-plugin/
├── .claude-plugin/
│   └── plugin.json
├── commands/
├── agents/
└── skills/
    └── my-skill/
        ├── SKILL.md
        ├── references/
        ├── examples/
        └── scripts/
```